**Why only some of an agent's commentary is visible**

Watching Claude Opus 5.6 work through tool calls with default Messages API settings, a developer sees brief comments but not extended ones. The dividing line is about a sentence or two. Text up to that length arrives in `text` blocks. Text beyond it is hidden together with the reasoning, because `thinking` blocks come back empty unless the request asks for summaries. The name for that longer text between tool calls is a progress update.